`rubric: { type: "text", content: STARTER_RUBRIC }` attaches a Markdown rubric to an outcome in Claude Managed Agents (beta). Here `STARTER_RUBRIC` is an ordinary TypeScript string constant that lists grading criteria. The field belongs to a `user.define_outcome` event, alongside a `description` of the deliverable, and that event is placed in the `events` array passed to `client.beta.sessions.events.send`.

```typescript
const STARTER_RUBRIC = `# Report rubric - starter, tune the criteria
- Every claim cites a source URL
- Includes a summary table with one row per competitor
`;

await client.beta.sessions.events.send(session.id, {
  events: [
    {
      type: "user.define_outcome",
      description: "Write a competitor-pricing report as report.md",
      rubric: { type: "text", content: STARTER_RUBRIC },
    },
  ],
});
```